The second turn of a tool use cycle with thinking, on the Claude API, is the request that carries the `tool_result`. Its input holds every block from the first turn: the tools configuration, the user message, the thinking block, the text response and the tool use request. The `tool_result`, which contains what the tool returned, follows them. The application must return the thinking block together with the tool results that correspond to it.